"Hire and onboard a new team member with Claude" is a Claude Academy tutorial in the Claude for Nonprofits in Action series. It uses Claude Cowork and spans a single hire from the moment a role opens to the end of the new team member's first 90 days. Along the way, Claude prepares the materials for hiring, plans the onboarding period, and answers a policy question from the new employee.